Dieter's MCP server runs in several regions, and its published JSON description gives one address with a placeholder for the region. He wants to confirm that the description covers the address he is connected to and names the right transport.

In this document, a Server Card, each connectable endpoint is a remote, and a remote's URL may contain `{var}` templates. The MCP Inspector web client (2.21.0 onward) handles them in the **Server Card** section of **Connection Info**, available on Streamable HTTP and SSE connections.

A remote matches when its URL, with the templates filled, equals the connected URL. The Inspector compares that matching remote with the connection on transport type. If none of Dieter's remotes matches, the missing match is listed as its own difference from the live connection.